**Design note: what a structured output schema can guarantee**

An issue tracker uses the Claude Agent SDK's structured outputs, which make an agent return JSON validated against a JSON Schema, to turn bug reports into records. This note settles which schema keywords the design relies on.

```typescript
const ticketSchema = {
  type: "object",
  properties: {
    title: { type: "string" },
    severity: { type: "string", enum: ["low", "medium", "high"] },
    reporter: {
      type: "object",
      properties: { email: { type: "string", format: "email" } }
    }
  },
  required: ["title", "severity"]
};
```

**Supported features.** The `enum` on `severity`, the `required` list and the nested `reporter` object are standard JSON Schema features that the SDK supports. So are `const`, `$ref` definitions and every basic type: string, number, boolean, null, array and object.

**The `format` keyword.** On the `email` field, `format` serves only as an annotation. The SDK accepts it, but its validator never enforces it, so the tracker verifies the address in its own code. Versions before v2.1.205 treated every schema containing `format` as invalid.

**Mistakes in the schema.** If an edit leaves the schema as invalid JSON Schema, the run fails at startup and the error states what is wrong. Earlier than v2.1.205, the invalid schema was dropped without notice and unstructured text came back. The tracker therefore runs on v2.1.205 or later.

**Authoring.** The schema above is hand-written. The team can instead define it with Zod in TypeScript or Pydantic in Python. Either library generates the JSON Schema and parses the response into a fully typed object, adding autocomplete and type checking wherever a ticket is used.